A game developer named Oluwaseun is working on rotation code and wants a quick command-line program in Go that asks Claude a math question. He has an API key and wants the shortest working shape for one question and one answer.

The Anthropic SDK for Go covers this with `client.Messages.New`, which sends a message to the Claude API. The client comes from `anthropic.NewClient`, and its key defaults to the `ANTHROPIC_API_KEY` environment variable:

```go
client := anthropic.NewClient()
message, err := client.Messages.New(context.TODO(), anthropic.MessageNewParams{
	MaxTokens: 1024,
	Messages: []anthropic.MessageParam{
		anthropic.NewUserMessage(anthropic.NewTextBlock("What is a quaternion?")),
	},
	Model: anthropic.ModelClaudeOpus5_6,
})
```

This call sets `MaxTokens` to 1024, sends a single user message containing the question, and selects the model with the constant `anthropic.ModelClaudeOpus5_6`. Oluwaseun imports `context` and `github.com/anthropics/anthropic-sdk-go/v2`, checks `err`, and then prints `message.Content`.